**Why does Claude Desktop make me name an Authorization server once I add a client secret? Can't it work that out from the MCP server?**

The field protects the secret. **Authorization server** is required on a managed MCP server whenever **Client secret** or **Client secret helper script** is set. Claude Desktop sends the secret only to the token endpoint of the issuer you name in that field. As a result, an MCP server that is misconfigured or compromised can't redirect the token exchange, and the secret with it, to another server. Enter a JSON array holding the `issuer` value exactly as the authorization server's metadata states it, for example `["https://api.box.com"]`.